# Code review: a session script for self-hosted Claude Managed Agents

A teammate submitted this shell script for the self-hosted Claude Managed Agents development stack on Docker Compose. It runs in the directory that holds `.env`.

```bash
export ANTHROPIC_BASE_URL=http://127.0.0.1:8400
export ANTHROPIC_API_KEY=$(grep '^ANTHROPIC_API_KEY=' .env | cut -d= -f2)

ant apply --yes quickstart-agent.md
AGENT_ID=$(ant beta:agents list --format raw \
  --transform 'data.#(name=="Quickstart agent").id' --raw-output)
SESSION_ID=$(ant beta:sessions create --agent "$AGENT_ID" \
  --environment-id "$ENVIRONMENT_ID" --transform id --raw-output)
```

**Wrong key (must fix).** The second line reads the Claude API key, which the server uses for model calls. The `ant` CLI has to send the server API key. Replace the line:

```bash
export ANTHROPIC_API_KEY=$(grep '^CMA_SERVER__API_KEY=' .env | cut -d= -f2)
```

**Unset environment ID (must fix).** `ENVIRONMENT_ID` never gets a value. The stack's environment is named `compose-sandbox`, so add this lookup ahead of the session command:

```bash
ENVIRONMENT_ID=$(ant beta:environments list --format raw \
  --transform 'data.#(name=="compose-sandbox").id' --raw-output)
```

**Agent file (approved).** `ant apply --yes` builds the agent from this Markdown file with YAML front matter:

```markdown
---
name: Quickstart agent
model: claude-opus-5-6
tools:
  - type: agent_toolset_20260401
---

You are a helpful assistant.
```

**Lookups (approved).** The agent query filters on `Quickstart agent`, which matches `name` in the file. The `beta:sessions create` call passes `--agent` and `--environment-id` and captures the new session's ID with `--transform id --raw-output`.